Where should the file go? Yusuf, who is testing Claude for allergy-friendly menu blurbs in a school-cafeteria app, has dropped his Java code loose on the desktop and has no project around it. The Claude API Java quickstart gives him a layout to copy. One command creates the project directory with a Java source directory inside it and moves into the project:

```bash
mkdir -p claude-quickstart/src/main/java && cd claude-quickstart
```

Next comes a build file, either `build.gradle.kts` for Gradle or `pom.xml` for Maven, that pulls in the Anthropic Java SDK. The program itself is saved as `QuickStart.java` in the Java source directory, which is usually `src/main/java/`. With Gradle, the build file names that program as the main class:

```kotlin
application {
    mainClass = "QuickStart"
}
```

Yusuf also needs JDK 25 or later, and his chosen build tool on the `PATH`.